**Q: So, the company just had a great quarter, and I figured page 1 of the initiation report could be headed "Company Update" with a title like "Strong Q4 Results". Would the initiating-coverage skill accept that?**

A: It would not, and its quality checklist in anthropics/financial-services rejects both phrases by name. Page 1 must carry an "INITIATING COVERAGE" header, not "Company Update". The title has to be thesis-focused, and "Strong Q4 Results" is the checklist's own example of the event-driven title to avoid. The first page also needs a rating box with six items: the rating, the price, the target price, the 52-week range, the market cap and EV (enterprise value).